# Decision guide: is an EFS workspace ready for real traffic?

Enterprise Frontier Safeguards (EFS) is in beta. On Claude Models on Google Cloud (Anthropic managed), its setup ends with a verification stage made of test requests to the workspace, a look for arriving objects in your bucket, and a check of the storage setting on the Workspaces page. Work through these questions in order before you move production requests.

**Does any other workspace already send data to this bucket?**
If yes, the object check can't settle the matter, because new objects don't demonstrate that the bucket selection took effect for this workspace. Ask your Anthropic account team before sending real traffic. If no, go on.

**Has a new object arrived under `safeguards-data/slab/` in your organization's folder?**
If no, the workspace gets test requests only, and real traffic stays where it is. If yes, note the time at which the first one arrived.

**Have 10 minutes passed since that first object?**
If no, keep waiting. Your existing workspaces continue to carry the real traffic, and the new workspace continues to receive nothing but tests. If yes, go on.

**Does the Claude Console show your bucket for cases and transcripts?**
Open https://platform.claude.com/settings/workspaces, select the EFS workspace, and read **Cases, transcripts** under **Data retention**. When it shows your bucket, this check passes. When the entry is missing or names anything else, contact your Anthropic account team before any real request goes to the workspace.